Running AI voice agents for phone calls involves several kinds of work: creating and configuring the agents, managing their actions, organizing knowledge bases, phone numbers and contacts, reviewing calls and analytics, and running agent simulations. All of these can be done from inside an AI assistant once the user's workspace is brought into it. That is the role that the Claude marketplace listing describes for the Synthflow connector, which works with a workspace on the Synthflow voice agent service.